`permission_error` is the `error.type` of a Compliance API missing-scope error. Its message has two lists: `Got` shows the scopes the key holds, and `Needed one of` shows the scopes that would satisfy the request.

```text
Missing required scopes. Got: ['read:compliance_activities'] Needed one of: ['read:compliance_user_data', 'read:org_audit']
```

In this example the key holds only `read:compliance_activities`, while the request needs either `read:compliance_user_data` or `read:org_audit`.